**Which directory do the EFS setup commands run in?**

Run them in the folder that received the download, which should have been empty beforehand. For Enterprise Frontier Safeguards (EFS, beta) customer-owned storage on Google Cloud, you can copy the two `terraform` commands from the Claude Console's **Connect storage** dialog, which displays them with your values. To get the download itself, choose the dialog's **Terraform** option and supply your project's ID. The file you save is named `customer-bucket-setup-gcs.tf`.